**Q: I'm on Claude Code v2.1.295 and nothing in my plugins references a git submodule, but cloning my marketplace repo still pulls all of them. What else could trigger that?**

Claude Code v2.1.295 or later normally limits the fetch to submodules that hold plugin files, but it fetches every submodule when it can't tell which ones those are. Check for two situations.

The first is a `SKILL.md` at the repository root. That makes the whole repository one skill's directory.

The second is a file Claude Code can't read: the marketplace file (`.claude-plugin/marketplace.json`), one of the plugin's config files, or `.gitmodules`.

These are examples of the fallback, so other unclear cases can trigger it too. A marketplace added with `--sparse`, or whose marketplace source sets `sparsePaths`, fetches no submodule.